Versioning an agent's know-how in the same commits as the application is an option in the Claude Managed Agents beta. There is nothing to upload and nothing to add to the agent's `skills` array (spelled `Skills` in the C# and Go SDKs). The convenience carries a risk: whatever skills the repository holds get loaded when the session begins, and nobody reviews them first, so restrict mounts to repositories you trust. The place to put these skills is the `.claude/skills` directory at the root of the GitHub repository that a cloud-sandbox session mounts.